Getting more results than the number you asked for is expected when looping over an Admin API list with the SDK: it keeps fetching pages, and `limit` only sizes each one. The `ant` CLI can cap the overall count for a Claude Enterprise organization's member and invite lists, but for group and role lists the same flag controls page size alone. That flag is `--limit`.